**Q: I saw `cache_control` sitting beside `model` and `max_tokens` in someone's Claude call, not attached to any message. Is that a mistake?**

It's valid, and it is called automatic prompt caching. You pass `cache_control={"type": "ephemeral"}` once at the top level of `client.messages.create(...)`, and the Claude API caches the last cacheable block. This is the simplest caching option, and it suits cases like a large document passed as `system`. In the Python SDK:

```python
response = client.messages.create(
    model="claude-opus-5-6",
    max_tokens=16000,
    cache_control={"type": "ephemeral"},
    system=large_document_text,
    messages=[{"role": "user", "content": "Summarize the key points"}]
)
```

Here `large_document_text` holds your document, say 50KB of context. The first request gets no discount; later ones pay less for the cached portion.